**More to learn than the fact that a block exists**

Knowing that Claude's thinking adds blocks to an API response is only a start for someone writing code to handle them. Claude Platform documents how thinking blocks and redacted thinking blocks work in some detail, and streaming and sending blocks back are just two of the points covered. The other two concern parts of how the blocks themselves function in a response. They are called summaries and signatures.